**If I run /wasted-product-spend in Windsor.ai for Shopping Feeds, it starts changing my campaigns straight away, doesn't it? That makes me a bit nervous.**

No, the fixes wait for you. In the Windsor.ai for Shopping Feeds plugin for Claude, the command is:

```
/wasted-product-spend
```

It picks out products that are spending money without converting in Google Ads, Microsoft Ads and Meta Ads catalog ads. Along with those products it offers fixes, and the plugin's listing describes them as "fixes that run after you approve them". Your approval comes before any of them is carried out.